The Zoom Reports API, part of Zoom's REST API, has two different retention periods according to the Minutes Calculation for Billing guide in the partner-built Zoom plugin for Claude (repository anthropics/knowledge-work-plugins). The guide lists 12 months for meeting data and only 1 month for participant data. Meeting records therefore stay available much longer than the records of who took part in those meetings.